Having finished a Python function that converts kilometers to miles, Aisha wonders how to make it available to her agent without running a separate server process. The Python Claude Agent SDK handles this with its in-process MCP server. Her function is already decorated with `@tool`, which gives it a name, description, and input schema. The next step is to wrap it with `create_sdk_mcp_server`, imported from `claude_agent_sdk`:

```python
from claude_agent_sdk import tool, create_sdk_mcp_server


@tool("convert_units", "Convert kilometers to miles", {"value": float})
async def convert_units(args):
    miles = args["value"] * 0.621371
    return {"content": [{"type": "text", "text": f"{miles:.4f} miles"}]}


converter_server = create_sdk_mcp_server(
    name="converter",
    version="1.0.0",
    tools=[convert_units],
)
```

The `tools` list holds the decorated function. To register the tool with Claude, she then passes the server among the MCP servers for her `query()` call. TypeScript's counterpart is `createSdkMcpServer`.